**How to start reading Claude Academy enrollments with the Admin API**

Eligible Claude Enterprise organizations can pull their members' Claude Academy enrollment records into their own systems through the Admin API. Anthropic's changelog describes the feature as generally available on Enterprise plans and directs it at IT departments and admins. The setup runs in this order.

1. Confirm the plan. The feature is offered on Claude Enterprise, to organizations that are eligible.

2. Ask the primary owner to create the key. The starting step belongs to the organization's primary owner, who creates an Admin API key with the `read:academy` permission. This permission was introduced along with the feature.

3. Put the key to use in your own software. It doesn't expire and it isn't tied to a person, so your systems can read the enrollment records without anyone being signed in.

4. Call the endpoint, which only reads data:

```
GET /v1/organizations/academy/enrollments
```

5. Look at when each record last changed. Every enrollment record that comes back shows this, and it can tell you when someone started a course or withdrew from one.

Of these steps, the second is the one with a role requirement. An IT admin who is building the integration depends on the primary owner for the key, since the primary owner is the person named for creating it.